An architecture firm wrote a TypeScript service months ago that answers its agent's requests to check floor plans, and its dependencies have been pinned ever since. The service is built on `EnvironmentWorker`. Now the firm wants architects to chat with the agent while slow checks run.

Async tools in Claude Managed Agents (beta, header `managed-agents-2026-04-01`) fit that goal, provided that the agent's model supports them. They are turned on when a session is created and can't be changed afterward. One step comes first: a client that serves calls with `EnvironmentWorker` or with the session tool runner must update to the latest version before using async tools. The firm should unpin and upgrade, and only then create sessions with the setting enabled. For how many calls run at the same time, both offer the `max_concurrent_calls` option, spelled `maxConcurrentCalls` in TypeScript and `MaxConcurrentCalls` in Go.